`text_editor_code_execution` is the `name` on `server_tool_use` blocks that record file operations by the Claude API's code execution tool. Its `input.command` is `view` (with `path`), `create` (with `path` and `file_text`), or `str_replace` (with `path`, `old_str`, and `new_str`). A `text_editor_code_execution_tool_result` block follows each call, and its `tool_use_id` matches the call's `id`.

```json
{
  "type": "server_tool_use",
  "id": "srvtoolu_01D5E6F7G8H9I0J1K2L3M4N5",
  "name": "text_editor_code_execution",
  "input": {
    "command": "create",
    "path": "new_file.txt",
    "file_text": "Hello, World!"
  }
}
```